**How Claude Desktop notices that an SSH host dropped the organization's rules**

An organization's policy reaches an SSH host along with deny and ask permission rules, but the host's Claude Code may not apply them. Starting with version 3.6556.1, Claude Desktop queries Claude Code on the host for the permission rules in effect. If not one of the sent deny and ask rules comes back listed as managed policy, the result is a failure. It is also a failure when Claude Code says it left the policy out and the managed settings it uses in its place lack one of the policy's limits. This query is Claude Desktop's policy check.